A film post-production house has a sound supervisor agent in Claude Managed Agents (beta) that passes dialogue cleanup and effects spotting to two helpers. The developer now wants a head-of-post agent above it, calling the supervisor, which would in turn call its own helpers.

Multiagent sessions do not support that chain. The lead agent, called the coordinator, delegates to the agents on its roster, and delegation stops at that one level. The rule is enforced: when a roster names an agent whose own config has `multiagent` set, the `agents.create()` or `agents.update()` call fails with a validation error. This holds whether the nested block has type `multiagent_20261001` or the older `coordinator` type, and the platform never flattens the hierarchy silently.

A layout that saves correctly puts the dialogue and effects helpers directly in the head-of-post agent's `subagents.predefined_agents`, with no `multiagent` field on either helper.